Three minutes pass, and then the request from a lab inventory system fails. Its developer generated one huge JSON schema that describes every instrument type with all of its possible settings, and she wonders whether a longer wait on her side would help.

It wouldn't, because the ceiling is on the Claude API. Structured outputs, which hold Claude's output to a JSON Schema, require the API to compile the schema, and the API enforces a compilation timeout of 180 seconds as its final limit on complexity. A schema can clear the explicit check, which is 256 tools with `strict: true` per request (some limits differ on Claude 5.5 and earlier models), and still run into the timeout if its compiled result is very large.

The way out is reducing the schema's complexity. Optional parameters, union types and nested objects are among the features that can inflate the compiled result.